# Worked example: what forcing a tool call adds in system prompt tokens

When a Claude API request includes `tools`, the API adds a system prompt that enables tool use. Each model has one token count for a `tool_choice` of `auto` or `none`, and most have a second listed count for `any` or `tool`. The `tool_choice` setting is how a developer requires a tool call instead of relying on prompting, and its default is `{"type": "auto"}`.

Suppose a team sends 1,000 requests, each with at least one tool, and considers moving from `auto` to `any`. The difference per request comes from subtracting the two counts:

| Model | `auto`, `none` | `any`, `tool` | Difference |
| :-- | :-- | :-- | :-- |
| Claude Opus 5 | 286 | 406 | 120 |
| Claude Haiku 5.5 | 286 | 406 | 120 |
| Claude Opus 4.8 | 290 | 410 | 120 |
| Claude Sonnet 5 | 354 | 474 | 120 |
| Claude Opus 4.7 | 675 | 804 | 129 |

On Claude Opus 5 or Claude Haiku 5.5, the 1,000 requests carry 286,000 system prompt tokens under `auto` and 406,000 under `any`. Claude Sonnet 5 starts higher, at 354,000, and reaches 474,000. Claude Opus 4.8 moves from 290,000 to 410,000. For Claude Opus 4.7, which has the biggest listed counts in both columns, the totals are 675,000 and 804,000.

The direction is the same for every model that lists both figures: `any` or `tool` takes more tokens than `auto` or `none`. The totals above cover the system prompt alone. They leave out tool definitions and the `tool_use` and `tool_result` blocks that carry calls and their outputs.